Marcus, a backend developer at a ticketing startup, has three things to run on a cluster: a web API that keeps no data of its own, a service that must keep its data and its network identity, and a log collector needed at the level of each machine. He doesn't know which kind of workload object suits which.

The example Kubernetes Operations skill, from the enterprise-devops sample in plugin-dev's advanced plugin example (anthropics/claude-plugins-official), sorts them as follows. Deployments are for stateless applications, so the API goes there and gets rolling updates for zero-downtime deployments, rollback after a failed deployment, and replica management for scaling. StatefulSets are for stateful applications and provide stable network identities, persistent storage, and ordered deployment and scaling, which fits the second service. DaemonSets are for node-level services such as log collectors, monitoring agents and network plugins, which covers the collector.